A two-person piano-tuning agency keeps its appointment server in containers on a single host. Claude can't reach it, and the developer wants a test that runs from inside the stack.

On a Docker Compose install of a Claude Enterprise MCP tunnel, change to the install's deployment directory and run the tunnel client's `doctor` command:

```bash
docker compose exec tunnel-client /tunnel-client doctor --config /etc/tunnel-client/config.yaml
```

Then fix whichever check fails. That command is for a `tunnel-client` container that is running. If the container is down, read its log:

```bash
docker compose logs tunnel-client
```

Take the error printed there and look it up among the tunnel client errors, one of the groups of messages in the MCP tunnel troubleshooting guide. The config path above is specific to Docker Compose; Helm installs use a different one.